**A plugin entry's `name` in a Claude Code `marketplace.json`**

The `name` string in a plugin entry (an object in the `plugins` array of a Claude Code `marketplace.json`) is the plugin's identifier. It may contain letters, digits, `.`, `_`, and `-`, and it must start with a letter or digit. Claude Code can't install a plugin named any other way, and `claude plugin validate` fails such names. Users type this value before the `@` when installing, even if the plugin's own `plugin.json` declares a different `name`.

```json
"name": "my-plugin"
```